A graduate student in accounting has a laptop full of Python packages from earlier projects and is unsure whether an old library will linger after she installs a new tutorial's requirements. For the knowledge-wiki quickstart in anthropics/claude-quickstarts, the dependencies come from one file:

```bash
pip install -r requirements.txt
```

That file pins the `anthropic` Python SDK at `>=2.0.0,<3`. Because her environment already held an older version, the quickstart's `skill.md` has her confirm that the upgrade took by printing the installed version:

```bash
python3 -c "import anthropic; print(anthropic.__version__)"
```

A result below 2.0 means the old version is still in place, and she fixes it with an explicit upgrade inside the same range:

```bash
pip install -U "anthropic>=2.0.0,<3"
```